A failed call to the Claude API's beta Update Google-Managed Project Data Controls endpoint may be one of the general HTTP errors or may carry a code specific to the endpoint. Status 503 can arrive with `authorization_check_unavailable`, and status 403 with `sandbox_egress_restricted`. Status 400 covers several codes, including `organization_not_eligible`, `key_profile_mismatch`, `storage_not_approved` and `cmek_not_approved`. To tell these cases apart, a client reads the value of `error.details.error_code` in the response body.